**Helper script credential kind in Claude Desktop on 3P**

**Helper script** is the **Credential kind** in Claude Desktop on 3P for organizations whose own tooling gets Google access tokens. It works with Claude Models on Google Cloud (Anthropic managed), the Claude API operated by Anthropic and billed through Google Cloud, on Claude Desktop 19.9903.0 or later. The helper is an executable, installed on each device, that prints a Google access token. To use it, open the in-app configuration window, select **Helper script** and enter the absolute path of the script.